The founder of a tutoring startup has two complaints about her agent. It forgets a student's goals between one conversation and the next, and she has a stack of older conversations that it never learned from. Anthropic's "Agents that remember" workshop (Code with Claude 2026) assigns each complaint to a different feature of Claude Managed Agents.

For the first, the advice is to reach for a memory store, a persistent filesystem the agent reads and writes, "when the agent needs to carry state across sessions right now." For the second, the advice is Dreaming, a batch job that reads transcripts and writes a new store. The workshop recommends Dreaming in two cases: when you have additional transcripts that you want the agent to remember from, and when you want the agent to reorganize its memory store to make it more effective.